**I keep seeing "output style" mentioned for Claude Code. What is it, and what comes included?**

In Claude Code, an output style is a set of instructions that governs three things for every response in a session: the role Claude takes, its tone, and the format of its replies. Out of the box you get the Default style plus four more built-in ones, named Proactive, Concise, Explanatory and Learning. You aren't limited to that list, because Claude Code also lets you write a custom style containing your own instructions.